`skip_auth` makes the SDK client for Claude Models on Google Cloud (Anthropic managed) send no `Authorization` header. It is meant for requests that go through a proxy that attaches the access token. The setting can't be combined with the client's credential options, such as a token provider or a Google credentials object. Its names in other SDKs are:

- TypeScript and PHP: `skipAuth`
- Go: `SkipAuth`
- Java: `.skipAuth()`
- C#: `GoogleCloudClientOptions.SkipAuth`
- Rust: `.auth(Auth::None)`